**Support ticket: "`RunUntilDoneAsync` doesn't let Claude work ahead"**

**Customer report.** "Our C# application uses the tool runner from the Anthropic SDK. One tool calls a slow weather provider. We wanted Claude to keep working during that call. The code is below, with `getWeatherTool` and `calculateSumTool` defined elsewhere."

```csharp
var client = new AnthropicClient();

var runner = client.Beta.Messages.ToolRunner(
    new MessageCreateParams
    {
        Model = Model.ClaudeOpus5_6,
        MaxTokens = 1024,
        Messages =
        [
            new BetaUserMessageParam
            {
                Content = "What's the weather like in Lima? Also, what's 19 + 6?",
            },
        ],
    },
    [getWeatherTool, calculateSumTool]
);

var finalMessage = await runner.RunUntilDoneAsync();
foreach (var block in finalMessage.Content)
{
    if (block.TryPickText(out var textBlock))
    {
        Console.WriteLine(textBlock.Text);
    }
}
```

**Reply.** The code is correct for getting Claude's final message from the tool runner, which is in beta. The request parameters come first and the tools second, `RunUntilDoneAsync()` returns the last message, and `TryPickText` picks out the text blocks for printing.

The behavior you want belongs to async tools, a Messages API feature that lets Claude continue while a slow tool runs. The tool runner doesn't support that feature, so Claude waits for each tool's result.

Neither half of the async tools flow can be handled inside the runner. Your tool function has no way to return a result saying that the tool is still running. If Claude calls the feature's wait tool, the runner treats it as an unknown tool and replies with an error such as `Error: Tool 'wait' not found`.

**Resolution.** Keep the code above if waiting is acceptable. To use async tools, replace the runner with a loop that you write yourself.